Tomasz has just taken over IT at a medical billing firm on Claude Enterprise. His predecessor's handover note says only "HIPAA is on," and he wants to know what that means for staff who run Cowork in Claude Desktop.

The note could describe three different states. The firm might have the unified HIPAA configuration. It might instead have the earlier HIPAA configuration for Claude Code (local mode) and Cowork (local mode), where "(local mode)" means a session that runs locally and not in the cloud. The computer setup for Cowork (local mode), which covers the Claude Desktop policy, network limits and local data, applies to either of these.

The third possibility is that the firm enabled HIPAA for chat only. In that case it has neither configuration. Tomasz should find out which state the firm is in before treating the Cowork setup as applicable.